**Q: When did Anthropic's test selection service first start struggling, and what did they try first?**

By October 2025, Anthropic's test impact analysis service, which decides which tests run on each change, was showing signs of strain, and the team was paged two days straight. The first patch was a bigger machine: they doubled the cores running the service, knowing the relief would be fleeting. It lasted 70 days. Sachin Malhotra, recounting this in September 2026, said ownership was murky even when the trend line was clear. No one wanted to own another piece of infrastructure, and the continuous integration (CI) team had larger priorities.